**Which strings count as invalid in the Agent SDK's `skills` list? I build that list from a config file and want to clean it first.**

In the Claude Agent SDK, the `skills` option lists the skills Claude may invoke, and each entry has to work as an exact skill name. Entries that get the list rejected include:

* an empty name
* a name with parentheses, commas, or control characters in it
* a name padded with whitespace
* a wildcard form, such as a bare `*` or a `:*` suffix

For config-driven lists, that means splitting `"pdf, docx"` into two entries, trimming stray spaces, and dropping blanks. `query()` rejects a bad list before starting the Claude Code process. This validation applies from TypeScript Agent SDK 0.3.221 and Python Agent SDK 0.2.129; earlier versions didn't perform it.